**A research sequence across startup stages**

Anthropic's Founder's Playbook, its guide to building an AI-native startup, presents a set of research exercises that begin in the Idea stage, before any building, and return later in a company's life.

**Idea stage, first: state something testable.** The guide's illustration moves from "Contract review takes too long," which cannot be meaningfully tested, to a hypothesis that can: in-house legal teams at mid-market companies spend 3+ days per contract review cycle because redlines are managed across email threads rather than a single version-controlled document.

**Idea stage, next: map the rivals.** The founder asks Claude to sort the competitive landscape by tier. The four tiers are direct competitors, indirect competitors, potential acquirers, and adjacent players who could move into the space. For each one, Claude is asked to argue the genuine threat it poses to the startup's success, and not merely the threat that is easiest to wave away.

**Idea stage, then: size the market.** Claude Cowork, the surface the guide recommends for research and analysis, can pull figures from dense industry reports, analyst filings, and market research documents. The founder builds TAM/SAM/SOM models of market size from publicly available data and pressure-tests their assumptions. The exercise also asks whether the market is expanding, consolidating, or mature, and whether the person who holds budget is the same person who influences decisions.

**MVP and Launch stages: repeat.** The playbook notes that market research and competitive mapping are not a one-time exercise. Founders keep making discoveries and changing their thinking through the MVP and Launch stages, so the guide says to run these exercises again whenever the hypothesis evolves.